**Q: SRE here. What does claude-tag-plugins offer for monitoring, errors and paging?**

Four service plugins in the `anthropics/claude-tag-plugins` repository connect @claude (Claude Tag) to monitoring and incident tools:

- `datadog` covers logs, metrics, monitors, dashboards, SLOs, events, traces and incidents.
- `grafana` covers dashboards, datasource queries, alerting, annotations and folders.
- `pagerduty` covers incidents, who's on-call, schedules, escalation policies and services.
- `sentry` covers issues, events, projects, releases and stats.

Each installs separately. Once the marketplace is added with `claude plugin marketplace add anthropics/claude-tag-plugins`, the Datadog plugin installs with `claude plugin install datadog@claude-tag-plugins`, and its skills activate automatically when relevant.